The `ncr-writeup` skill, which writes nonconformance reports in Anthropic's Claude for Manufacturing plugin, requires no connector: it runs on pasted findings, inspection exports and uploaded drawings. Otherwise it reads three places. The consolidated dataset from `data-consolidate` supplies work orders, lots and on-hand inventory, and its `inventory` tab has one row per part per location. The ERP (Oracle NetSuite or Infor M3) supplies shipments, which the workbook never carries. Microsoft 365 supplies drawings, specs and the quality document library.